# The MCP deprecated registry

An implementer of the Model Context Protocol (MCP) often needs to know what is on its way out, and by when. SEP-2596, created on 2026-04-17 and now Final, answered that need with the *deprecated registry*, one page at `docs/specification/draft/deprecated.mdx`. It lists every specification feature currently in the Deprecated state, the state of a feature that remains in the specification but is scheduled for removal. Without it, the picture would have to be assembled from entries scattered over many revision changelogs.

A row holds five items: the feature, its deprecation SEP, the revision in which it became Deprecated, the documented migration path, and its earliest removal. The last item has a precise meaning. Each deprecation SEP sets a minimum deprecation window, a number of months the feature must remain Deprecated, and the earliest removal is the first specification revision released as Current on or after that window has run out. It marks eligibility only, since features may remain Deprecated for much longer.

Rows follow the feature through its lifecycle. Deprecating a feature adds its row. Removing the feature moves the row into a Removed section on the same page, together with a link to the changelog entry for the removal. The page is thus both a list of pending retirements and a history of completed ones.

The registry is the canonical place to look, yet it has no normative force. It is a derived view, kept consistent with two kinds of normative record: the deprecation notices attached to individual features and the changelog entries. Anyone citing a deprecation as a requirement should cite those records.